**One Messages API call per question**

Generating a SQL query from a question takes a single request to the Claude Messages API in the Claude Cookbook's Python example. The schema and the question travel together in one message with the `user` role, the model is `claude-opus-5-5` (stored in `MODEL_NAME`), and the output limit is 2048 tokens:

```python
response = client.messages.create(
    model=MODEL_NAME, max_tokens=2048, messages=[{"role": "user", "content": prompt}]
)
```

That request is wrapped in a function that hands back the SQL text as a string, so callers write `sql_query = ask_claude(question, schema_str)`. Its signature is `ask_claude(query, schema)`.